**Briefing: The Orshot Connector for Social Media Marketing**

*What it is.* Orshot generates images, PDFs and videos from templates. Its connector appears in the Claude marketplace with this summary: "Automate Videos, PDFs and Images from templates for marketing, post to social platforms, and track and grow engagement". The connector therefore covers producing content, publishing it and measuring the result.

*Producing video.* Through the connector, Claude can render true video. Individual elements of a design can have their own animations and transitions, and the soundtrack can come from the user's brand kit. Before spending a render, the user can view a free motion preview.

*Staying on brand.* The brand kit is the user's collection of brand assets in Orshot: colors, fonts, images, videos and audio. The connector uses it to keep output on brand. For additional material, Claude can pull free stock photos and video directly into a design.

*Publishing.* Claude can draft social posts, schedule them and publish them. It can also learn the best time to post, and that timing is derived from the user's own engagement data.

*Measuring.* Claude can read back reach and engagement analytics.

*Automating.* For recurring output, Claude can build and run automation workflows, which keep producing content on a schedule.

A marketer could combine these steps: preview the motion of a video for free, render it with audio from the brand kit, schedule the post for the learned best time, and later ask Claude for its reach and engagement.